The default workspace, which every Claude Platform organization has, carries a `wrkspc_` ID like any other workspace. List Workspaces in the Admin API leaves it out of the results unless the request passes `include_default=true`. The Claude Console shows it without any extra step: the **ID** column at `platform.claude.com/settings/workspaces` lists it along with all the other workspace IDs.